The security policy of the Anthropic SDK for Rust, SECURITY.md in anthropics/anthropic-sdk-rust, covers recognition for people who report vulnerabilities. It states: "With your permission, we will acknowledge your contribution in the security advisory." The advisory is the notice that Anthropic publishes on GitHub after a fix is available, and the acknowledgment depends on the reporter agreeing to it.